A team that keeps its competitor docs in a Drive folder, or that wants the finished teardown as a Doc it can share, can cover both needs with one connector in Claude Cowork. Adding Google Drive lets Claude read that folder during a competitive heuristic audit and write its scored results back as a Doc. This connector is marked optional for the audit, and the user controls what access it has.